A homeschooling parent gets a short math check and a teacher guide from Claude, and notices a line at the bottom of the guide: "The standard, progression, and common errors here reflect general best practice." He wonders what put it there.

The footer comes from Anthropic's `k12-check-for-understanding` skill. It applies when the Learning Commons Knowledge Graph, a connector that gives Claude access to academic standards, is not connected. In that case the skill has Claude work from the standard as it knows it and add that exact sentence to the teacher guide as a footer. Claude is to say nothing about what was or wasn't retrieved. The skill also sets two prohibitions: Claude must never invent Knowledge Graph citations, and it must never cite research it hasn't seen.